An internal form at a bus-charter company lets engineers request a new place to send Claude traces. Its author wants the form to catch oversized input before an admin tries to enter it.

The request becomes an OpenTelemetry destination, which holds an OTLP endpoint URL and the request headers that the Claude API sends with span deliveries. The form can check these limits:

| Setting | Limit |
| --- | --- |
| Endpoint URL | 2,048 characters |
| Number of request headers | 20 |
| One header name | 128 bytes |
| One header value | 4,096 bytes |
| All names and values together | 16,384 bytes |

The URL is measured in characters and the header sizes in bytes. Check the combined total as well as each header. Four values of 4,096 bytes each already add up to 16,384 bytes, so their names would push the total over the limit.